At most 5 future cron occurrences are reported for a scheduled Claude Managed Agents deployment managed with the Anthropic Terraform provider. A paused deployment still shows timestamps, which describe what its schedule would do after being unpaused, and an active deployment shows them too. An archived deployment, one with `archived_at` set, shows none. These timestamps appear in the read-only `upcoming_runs_at` attribute under `schedule.cron` of `anthropic_beta_deployment`.